Thousands of open-source libraries become available to an organization that transitions from C to Java. Data science and machine learning capabilities open up for one that leaves proprietary systems for Python. Both cases illustrate a wider claim, that the libraries, tooling and active communities around modern stacks mean fewer custom solutions have to be built for common problems. Anthropic makes that claim, with these two examples, in its Code Modernization Playbook.